Which replies are safe to build on? A developer writing the main loop for a freight dispatch agent needs one function that answers this after every turn, since a backup model is allowed to step in.

The agent uses message threads (beta header `message-threads-2026-08-12`), which store the conversation on the server, together with server-side fallback on the Claude API. The checks go in a fixed order:

1. Read `stop_reason`. With `"refusal"` or `"schema_enforcement_failed"`, do not continue. Start a new thread without the refused turn (or with it rephrased), or without the mismatched response.
2. Otherwise, search `usage.iterations` for a `fallback_message` entry. When streaming, take it from the final `message_delta` event.
3. If no entry exists, continue from this response's `id` as usual.
4. If one exists, a fallback model produced the response, and its `id` cannot be continued.